**I'm Primary Owner, so why can't I allow this blocked skill?**

*I thought a Primary Owner in Claude Enterprise could override any result of the security scan. The banner on this skill won't let me.*

Your role is sufficient for allowing versions, but the override isn't offered for every result. Some results of Claude's skill and plugin security scan can't be allowed, and the banner then reads **This kind of scan result can't be allowed.** Allowing is possible only where the banner shows the option, such as **Allow anyway…**.

For a blocked skill or plugin, the person who added it can change its files based on the reason in the banner and upload it again. Resubmitting unchanged files gives the same result.